**Who cleans up old session transcripts**

Two copies of a transcript follow two different rules in the Claude Agent SDK for TypeScript. The local files under `CLAUDE_CONFIG_DIR` get swept by the CLI according to `cleanupPeriodDays`. That sweep is independent of an external `SessionStore`, where the SDK leaves data in place unless you call `deleteSession()` on a store that has a `delete()` method. Anything automatic in the external store, whether scheduled cleanup, a TTL or lifecycle policies, has to be set up by you to match your compliance requirements.